**Submit for review** appears twice when you publish a Linked billing app (Claude Platform OAuth, beta) in the Claude Console. The first sits on the app's page and works only after unsaved changes on the tabs are saved. The second ends the dialog box that follows. Before reaching it, you may see **Prove your domain**, **Include your connectors**, and a checkbox accepting the Linked Billing Beta Terms, which the dialog labels Linked Billing Terms.